**A run that ended when its Managed Agents session was archived**

Background work can be cut short by a cleanup job that archives every `idle` session it finds. In Claude Managed Agents (beta), that is one of two possible outcomes when a workflow run is still open: the archive succeeds and the run ends with it. The other is a 400 error, which `idle` status does not rule out. The order that avoids both is to let every run finish, or ask the agent in a `user.message` to stop them, then confirm `idle` and archive.